# Giving one shell its own mcpdo daemon

To keep one shell's mcpdo connections and daemon state apart from other shells in MCP Inspector v2, that shell needs its own values for `MCP_INSPECTOR_DAEMON_DIR` and `MCP_INSPECTOR_DAEMON_TOKEN`. One command exports both, after making a new `0700` directory below `$TMPDIR/mcp-conn-<uid>/` and vetting that parent for ownership and symlinks, since `$TMPDIR` may be shared:

```bash
eval "$(mcpdo private)"
```

The separation does not protect you from processes under your own UID, which can read the token once they learn the directory. Only a container or another user account gives hard isolation. This feature is called private mode.